# The Terraform folder in an EFS storage setup

Customer-owned storage is the part of Enterprise Frontier Safeguards (EFS, in beta on Claude Platform) that places Sealed Safety Data in a bucket the customer owns. On Amazon S3, the Claude Console's **Connect storage** dialog can supply a Terraform file that creates the bucket, its KMS key and the IAM roles Anthropic works through. The file needs Terraform 1.5 or later, with version 5 or 6 of the AWS provider.

The folder that holds the file matters at both ends of the job. At the start it must be empty, since Terraform loads every `.tf` file it finds in a folder. With the file saved, `aws sts get-caller-identity` confirms that the terminal is working in the bucket's AWS account.

The apply uses the dialog's commands, which already carry your values, and the file stays unedited. Terraform shows a plan before it accepts `yes`, and that plan should be read on the first apply and on each later one. If the first plan lists anything to destroy, stop there. A successful run ends with `Apply complete!` and lists outputs, among them the bucket's name, its region and the key's ARN.

Afterward the folder is the home of Terraform's state, because the file contains no backend block. All of it has to be kept, including:

- `terraform.tfstate`
- `.terraform/`
- `.terraform.lock.hcl`

Without the state, the next apply fails at the bucket. It keeps failing until the state is restored or `terraform import` is run for the resources.